**What a converter between two skills signals**

A converter or translation layer sitting between two skills in Claude for Manufacturing is treated as evidence that either the producer or the consumer has the wrong data shape. The plugin's remedy is to correct the skill at fault, so that the output of one is precisely the input of the other. This requirement comes first among the rules for the plugin's handoff contracts and is titled "No transformation step in between".